The memory tool suits Claude API applications with any of three needs. The first is maintaining project context across multiple agent sessions. The second is applying lessons from past interactions, decisions and feedback when a new task begins. The third is building a knowledge base gradually, with the material held in memory files so that it need not all occupy the context window. Claude 4 and later models support the tool, and the application keeps the files.